**Retry or report: handling a lost MCP tool call in Claude Code**

Once you know whether an interrupted tool call took effect, act on that answer. A completed action should not be repeated; let Claude know what happened, as it never saw the tool's result. A missing action can be requested from Claude again without a manual reconnect, because the next call to any of that server's tools makes Claude Code connect anew. This applies to HTTP MCP servers and claude.ai connectors after the error `MCP server "<name>" connection closed before the tool call was answered`.